Before any candidate model or effort setting is run, a team hunting for a cheaper Claude configuration has to decide what eval score counts as good enough, and has to say why. It might pick the top score from the repeated runs of its current setup. What it may not do is wait for the numbers and then adopt the current setup's average as the bar. Fixing the score and its rationale ahead of round 1 is called pre-registering the quality floor, and every model × effort cell is judged against it.